Waits of 1, 2, 4 seconds and so on, capped at 60, suit most server-side failures of the Compliance API. That schedule covers a 500 lacking `x-should-retry: false`, plus 502, 503, 504 and 529. It doesn't cover every 503. Some on the local session endpoints stem from an organization's settings or encryption key, not from load. One on Security posture can recur repeatedly for a single organization. Two more are recognized by `error.details.error_code`: `organization_data_location_unknown`, and `deletion_not_run` when it comes with `x-should-retry: false`.